**A hard workload at `medium` is not getting enough thought**

Under-thinking on difficult tasks is a sign that Claude Sonnet 5 is running at too low a setting. Telling the model in the prompt that the task has multiple reasoning steps and should be thought through before answering is a valid measure, but it is held for two cases: wanting finer control at `medium`, or being bound to `low` by latency. Otherwise the change to make first is lifting the Claude API effort parameter to `high` or `xhigh`.